**Q: After our admin accepts the Platform Zero Data Retention terms, which Claude workspaces actually get ZDR? I'd like to switch it on one at a time.**

Access doesn't arrive one workspace at a time. If your organization has Legacy ZDR, accepting the terms in the Verification Portal gives your workspaces access with zero data retention (ZDR) to the models those terms cover. Once that access is on, it reaches every workspace without 30-day retention in the organization that serves your end customers (the customers of your platform). The Default Workspace is included. Any ineligible end customer whose traffic sits in such a workspace would get ZDR, so create their separate workspace with 30-day retention before you send their requests to the covered models.